`/schedule` in Claude Code gained a warning in version 2.1.317, released on November 3, 2026. The warning appears when a new cloud scheduled task gets connectors that the user did not ask for. Besides reporting the unrequested connectors, it tells the user how to remove them.